The legal operations manager at a consumer app company has just deployed an agent that reads the product team's tickets, and he wonders whether Monday's memo can be relied on. For the Launch Radar template in Anthropic's claude-for-legal repository, the README's answer is not yet: it is not a production-ready agent. Five steps come before trust. The team points it at their tracker by editing `mcp_servers` in `agent.yaml` and `subagents/tracker-reader.yaml`. They load their risk calibration, the tables of what usually blocks, requires work or is FYI, from `../../product-legal/CLAUDE.md`; without it the classifier falls back to noisy keyword triggers. They set the cadence in a scheduler such as cron or Airflow, not inside the agent. They run an evaluation. Finally, the product counsel reviews the first few outputs against their own read of the same tickets.